Every month, a consultancy's finance manager, Priyanka, tries to work out how much Claude usage belongs to each customer engagement. She keeps a spreadsheet and asks consultants which Cowork projects were for whom. The firm uses Claude Desktop in a third-party (3P) deployment.

Claude Desktop v18.57950.1 (2026-12-08) added `usageTags`, a 3P configuration key in beta, that fits this job. It provides tags, such as client, that people fill in on Cowork projects. The organization's telemetry collector receives each project's tags together with its usage, so administrators can see what a project costs. For Priyanka, the administrator would use `usageTags` to offer a client tag, consultants would fill it in on their Cowork projects, and the usage arriving at the collector would carry the client for each project.